The Claude Security plugin, a beta vulnerability scanner for Claude Code that Anthropic announced on Jul 22, 2026, is named `claude-security` and comes from the official Anthropic marketplace. Getting started takes two steps. First, install it through this command:

```
/plugin
```

Then run the plugin with its own command:

```
/claude-security
```